**Connecting a Claude Code plugin to PostgreSQL**

A plugin that works with PostgreSQL can be built in three steps: a layout suited to MCP (Model Context Protocol) integration, an stdio MCP server configured for the database, and a hook on the Stop event that ensures connections close properly. The plugin-structure skill supplies the layout, mcp-integration shows the server configuration, and hook-development provides the hook pattern. This sequence is the "Building a Database Plugin" use case in the README of plugin-dev, Anthropic's Plugin Development Toolkit for Claude Code.